**Is there a Claude plugin for privacy lawyers, and what does it actually handle?**

Yes. Privacy Legal is a plugin listed on the Claude marketplace at claude.com/marketplace/plugins/privacy-legal. According to its listing, it does five kinds of work. It triages processing activities. It generates Privacy Impact Assessments (PIAs). It reviews Data Processing Agreements (DPAs), whether you act as controller or as processor. It drafts responses to Data Subject Access Requests (DSARs) within statutory timelines. Finally, it monitors policy drift against practice, which means watching for gaps between what the policy says and what is actually done. The listing page has an "Add to Claude" link.